`agents.update()` in Claude Managed Agents (beta) performs a merge when it sends a `multiagent` block of type `multiagent_20261001` to an agent whose stored block already has that type. The merge proceeds level by level. Every object in the request needs its `type`, and any key left out keeps its stored value. This JSON fragment changes `workflows` and leaves the block's other keys as stored:

```json
{
  "multiagent": {
    "type": "multiagent_20261001",
    "workflows": {"type": "disabled"}
  }
}
```